# Decision guide: analysis for the commerce-agents merchant agent

The merchant agent in Anthropic's `commerce-agents` repository is the back-office agent used by a business's staff. When a merchant deployment has `enable_analysis` on, it can run analysis in two ways, and the target platform decides which of them is open.

| Method | Anthropic API | GCP Vertex AI | AWS Bedrock | Microsoft Foundry | In-house gateway |
|---|---|---|---|---|---|
| Hosted code execution | Yes | No | No | Only deployments hosted on Anthropic | No |
| `execute_analysis_query` | Yes | Yes | Yes | Yes | Yes |

**If you deploy on Vertex AI, Bedrock, or a gateway,** use `MerchantBackend.execute_analysis_query`. It executes in your own infrastructure and hands back an ordinary tool result, which is why no platform excludes it.

**If you deploy on the Anthropic API, or on a Foundry deployment hosted on Anthropic,** hosted code execution is also available. The setting `analysis_use_code_execution` mounts the `code_execution_20260120` server tool.

**If you start from the retail example,** expect the query method. The example mounts the sandbox only when `MERCHANT_ANALYSIS_CODE_EXECUTION=1` is set.

Two further points concern `analysis_model`, the config field that names the model for the merchant's analysis delegate. First, it shares a client with `model` and `memory_model`, so all three models have to be present on the platform that client targets. Second, the delegate sends thinking just as calls on `model` do: in `thinking_mode`, at the role config's `thinking_effort`. The default mode, `adaptive`, is accepted by every model from 4.6 on. The other mode, `between_tools`, is accepted only by models that document it.